If your server is down long enough to miss all delivery attempts for a `session.status_terminated` notification, your records may show that Claude Managed Agents session as still active, with no error or notice telling you otherwise. Anthropic discards a webhook event once its final attempt fails rather than holding it. To close such gaps, list or fetch the sessions, vaults or other resources that matter and correct your state from them. This step, reconciliation, is needed because webhooks are not a durable log.